**Q: My users mostly say things like "that call last week about pricing." What do I need set up so Claude can find it through Zoom's MCP server?**

That situation matches what the Zoom plugin's zoom-mcp skill calls the semantic search and meeting assets path. The skill recommends it when the user starts from content, a topic, or a time range.

It has three prerequisites. Two are scopes, meaning permissions granted to the Zoom access token:

- `meeting:read:search`
- `meeting:read:assets`

The third is that Zoom's AI Companion features, such as Smart Recording and Meeting Summary, are enabled. The skill lists those features as the condition for getting useful recap data. With all three in place, the path runs `search_meetings` and then `get_meeting_assets`.